Hearing that Claude can now send email for her colleagues, a customer support lead has two questions. Can it also post a shift update into her group's Microsoft Teams channel? And will the searches she runs every day behave differently?

The answer to both is no. When Claude's Microsoft 365 connector gained write tools, which let Claude act as well as look things up, Microsoft Teams was not included: Teams is still read-only through the connector. The write tools apply to email, calendar events, mailbox settings, and files in OneDrive and SharePoint. She therefore has to post the Teams update herself. Her daily lookups are not affected either, because reading and searching through the connector are unchanged by the addition of write tools.